Rafael inherited a legal-drafting prototype in Java. He upgraded the Anthropic Java SDK to get a newer Opus model, and then some references to old models in the code no longer resolved.

Both effects trace to the same release. Anthropic Java SDK 2.3.0, published 2025-08-05, added the `claude-opus-4-1-20250805` model and removed older deprecated models. Rafael has to find the places that name removed models and point them at models the SDK still includes. Before he settles on `claude-opus-4-1-20250805` as the replacement, one later change is relevant: SDK version 2.37.0, released 2026-06-05, marked Claude Opus 4.1 as deprecated. That model ID first appeared in 2.3.0, but in later versions it carries the deprecation.